# Briefing: the three repository-specific Important rules in anthropic-sdk-csharp

**What the document is.** `REVIEW.md` holds the code-review instructions for anthropics/anthropic-sdk-csharp, the repository of the official Anthropic SDK for C#. It separates issues to report as Important, as well as functional bugs, from issues to leave unreported. Most of the file is produced by a generator, so edits to that text belong in the generator. The one place for rules about the repository's hand-written code is headed "This repository's own rules", and it names three Important findings.

**Blocking on tasks.** Calling `.Result`, `.Wait()` or `.GetAwaiter().GetResult()` on an unfinished task is reported. The exception is code inside a synchronous `Stream` or `Dispose` override.

**Awaiting in library code.** Within a library project under `src/`, an `await` that has no `.ConfigureAwait(false)` is reported. Three things fall outside the rule: `await foreach`, the `src/Anthropic.Tests` project and the `examples/` directory. A plain `await` in a test or an example therefore draws no finding under it.

**Incomplete platform clients.** A class that derives from `AnthropicClient` is called a platform client, and it is reported if any required piece is absent. It needs `ShouldAutoResolveCredentials => false`. Its `WithOptions` override has to return a new instance of the same class built with the same credentials. Both `BackendAdaptationHandler` and `OpenTelemetrySource` have to be set in two constructors, the public one and the private one called by `WithOptions`, so setting them in the public constructor alone leaves the client short.